`rbac_group_name` gives the resolved display name of an RBAC (role-based access control) group in the Claude API's List User Activity response (`GET /v1/organizations/analytics/users`, Claude Enterprise plan, `read:analytics` scope). It is returned next to `rbac_group_id`, the tagged group identifier on rows grouped with `group_by[]=rbac_group_id`, when name resolution is available. If the group has been deleted or its name could not be resolved, the value is null. `rbac_group_id` remains the stable key in those cases.